`vault_credential` is the value of the `type` field on the object returned by the Claude API's Update a Credential endpoint (beta, `anthropic-beta: managed-agents-2026-04-01`). It marks the object as a credential stored in a vault. Two identifiers accompany it in a sample response: the credential's own `id`, which begins with `vcrd_`, and the `vault_id` of the containing vault, which begins with `vlt_`. The excerpt below shows all three.

```json
{
  "id": "vcrd_011CZkZEMt8gZan2iYPQfSkw",
  "type": "vault_credential",
  "vault_id": "vlt_011CZkZDLs7fYzm1hXNPeRjv"
}
```